**How many exit conditions does a Managed Agents event loop need? My Java version has just the idle one.**

It needs two. Add a `break` for `event.isSessionStatusTerminated()` alongside the idle check. The idle exit stays conditional: leave only when the stop reason is not `requires_action`, since that reason means the session is waiting on your client.

```java
try (var stream = client.beta().sessions().events().streamStreaming(session.id())) {
    // send the user message here, after the stream is open
    for (var event : stream) {
        if (event.isSessionStatusIdle()) {
            if (!event.asSessionStatusIdle().stopReason().isRequiresAction()) break;
        } else if (event.isSessionStatusTerminated()) {
            break;
        }
        // message, tool-use and error branches go here
    }
}
```

The for-each form requires Anthropic Java SDK 3.3.0 or later. A session error event is not a third exit, as work can stay open after one.